For a chat or agent built on Claude whose user wants the finished result, the `/claude-api latency-optimize` workflow assumes that the whole task's time is the wait that usually matters. This corresponds to time to last token (TTLT): how long until the full task is finished, counting every model call and tool run. The workflow treats this as a default and states it as an assumption; a developer's own choice of metric is used when one is given.